**Nearly 25,000 employees using Claude: which company?**

Nearly 25,000 employees at one company have access to Claude assistants, by Anthropic's account. The company is Travelers. The count is approximate, stated as "nearly" 25,000, and it appears as one of two headline results in the customer case study "Deepening risk expertise through AI," which Anthropic published about how Travelers deploys AI across its business.